**I run a small WooCommerce shop and I'm buried in messages about refunds and broken checkouts. What would the Chatway plugin for Claude actually do for me?**

The Claude marketplace listing for WooCommerce Customer Support by Chatway names several jobs. On the diagnostic side, it says the plugin identifies checkout issues, payment failures and lost sales opportunities. For daily support, it drafts personalized replies to questions about orders, shipping and refunds, and it prioritizes tickets. The listing also says it generates reports for your WordPress developer. One limit applies to all of this: the plugin works with Chatway conversations, without direct access to live orders.